**My agent ran two slow jobs, one finished, and the user heard nothing about it. Why?**

With async tools on the Claude Messages API, you answer a slow call with a `status: "running"` result and send the outcome later. When one call finishes while another is still going, Claude can write up the first and then call `wait` for the second. That makes the report text before a tool call, and on some models such text comes back as a `thinking` block, empty at the default `thinking.display`.

If users must see these reports, give Claude a custom tool that delivers a message to the user, for example one named `send_to_user`. The report then reaches your application as a tool call. The pattern isn't tied to a single model.